**Intent classification and backend actions in the Zoom plugin's LLM flow**

The LLM integration flow recommended by the team-chat skill of the partner-built Zoom plugin, found in the GitHub repository anthropics/knowledge-work-plugins, separates classifying a Zoom Team Chat message from acting on it. The LLM (large language model) classifies the user's message into an intent such as meeting actions, help or status. Safe backend actions are executed in the following step, and the skill gives creating or listing meetings as examples. Classification is step three of the five-step flow, and execution is step four.